**Helper script checks in Claude Code on macOS and Linux**

The **Helper script** and the **OTLP headers helper script** from the Enterprise Admin Console run in Claude Code in the terminal on macOS and Linux only if the developer's account can't change any of four things: the script, the interpreter on its `#!` line, any file that an argument names, and every folder above those files. One way to meet the rule is to make all of them owned by root with mode `755`. Neither script runs when Claude Code itself runs as root. This applies where the console manages Claude Code.